Visitors to a museum café in Madrid can expand a panel to see how an ordering assistant reasoned about their request. The developer runs Claude's reasoning through a translator for display, then overwrites the stored original with the Spanish version before sending the menu lookup's result back to Claude Sonnet 4.6.

The overwrite has to go. Each thinking block, the part of a response that holds Claude's reasoning, comes with a signature, and the Claude API uses cryptographic signatures to verify that thinking blocks are authentic. When an application posts tool results, it must include the entire unmodified thinking block that accompanied the tool request, with the signature as part of it.

Two copies solve the problem. The translation serves the display panel only. The original block, with its text and signature exactly as received, travels in the request that carries the `tool_result`.